**Page 8 was refused: where the export picks up**

An export walking through a paged Claude Compliance API list has stored seven pages when its request for the eighth is turned away for exceeding a rate limit. Nothing from page 8 arrived, so the job must keep the cursor (its position marker) that came with page 7. It sleeps for as many seconds as the `retry-after` response header specifies, then repeats the same request with that same cursor. This is the prescribed handling of status 429 Too Many Requests.